**Q: What actually makes the Claude API return a 429? I'm only sending a handful of requests a minute, so I don't see how I'm "too fast".**

Request count is just one of three per-minute rate limits. The Claude API returns HTTP 429 with error type `rate_limit_error` when you exceed any of these:

- RPM: requests per minute
- ITPM: input tokens per minute
- OTPM: output tokens per minute

A few requests can therefore go over a token limit while staying below your RPM, if the prompts or the responses are large enough. To see where you stand, read the `anthropic-ratelimit-*-limit` and `anthropic-ratelimit-*-remaining` response headers. A 429 from one of these three limits is retryable, and the `retry-after` header tells you how many seconds to wait.